**Blast Radius: how the `rm` report is computed**

Blast Radius, a Claude Code mod that previews risky shell commands, reports the files an `rm -r`, `rm -f` or `rm -rf` would delete. The list shows the first 10 files. Counts come from `find` and sizes from `du -k`, so a size is the space on disk to the nearest kilobyte. The count is approximate: a path matched twice is counted twice, and a file name with a line break is not counted. A very large tree can take a few seconds to measure.